**Q: How do I get the vulnerability scanner running in Claude Code?**

It takes an install and a command. The scanner is Claude Security, available as a beta plugin for Claude Code since the Jul 22, 2026 announcement, and the plugin's name is `claude-security`. First, use the `/plugin` command in Claude Code and install `claude-security` from the official Anthropic marketplace:

```
/plugin
```

Once it is installed, run the plugin's own command:

```
/claude-security
```

The plugin finds and verifies vulnerabilities and can draft patch files for you to review and apply. Be aware that each scan counts toward your usage.